**Porting a hand-built HTTP request to Anthropic-managed Google Cloud**

A script that sends its own HTTP requests, with no SDK, is moving to Claude Models on Google Cloud (Anthropic managed). Request bodies stay as they are on the Claude API, but the URL and the credentials change. The workspace is identified inside the URL, so the script must not send `anthropic-workspace-id`, and it must not send `x-api-key` either. What proves the caller's identity is a Google access token, carried in the header `Authorization: Bearer <Google access token>`.